Contacting Anthropic support replaces the Console submission step for some organizations that use sign-up from your connector. It is the route to take when your Claude Console organization has a data setting such as zero data retention, HIPAA readiness, or a customer-managed encryption key, because those organizations can't submit connectors in the Console. Sign-up from your connector is the feature that offers **Continue with Claude** in a dialog box to people who add your connector, and it belongs to the Signing in with Claude beta.